**Q: New to this, sorry if it's basic. I just want to ask Claude for one number from TrueGradient, like the forecast for a single SKU. Which part of the TrueGradient Planning Analysis plugin does that?**

That job belongs to `truegradient-forecast-lookup`, one of the five skills in the TrueGradient Planning Analysis plugin for Claude. It can look up three kinds of value in TrueGradient data: the final forecast, actual sales, or the forecast uncertainty interval.

A single SKU is only one way to narrow the request. According to the plugin's listing, a lookup can target a specific product, SKU, variant, category, brand, channel, customer, region or time period. You could therefore ask for one brand's actual sales or for the uncertainty interval on a region's forecast.